`global.anthropic.claude-opus-4-8` identifies Claude Opus 4.8 on Amazon Bedrock (bedrock-runtime). The platform listed simply as Amazon Bedrock uses a shorter ID for the same model, `anthropic.claude-opus-4-8`. A third AWS-related platform, Claude Platform on AWS, takes neither of these prefixed forms. Its model ID for Claude Opus 4.8 is `claude-opus-4-8`, the same string used on the Claude API.